**Before we commit to Claude Fable 5.2 on Amazon Bedrock for an agent, is there a short list of agent features we shouldn't rely on?**

There is. For Claude Fable 5.2 and Claude Mythos 5.2 on Bedrock, Anthropic's docs show no support for these:

- the tool runner compaction helper
- fallback credit
- mid-conversation tool changes
- the SDK classes that connect browser use or computer use to your own browser or desktop

Plan the agent as if none of the four is available on Bedrock. On-demand, background and keep-tail compaction are also unlisted for these models there. Because Bedrock serves both models only on `bedrock-runtime`, check that endpoint's documentation page for further gaps.